Whether an adverse event counts as expected turns on events that have actually been seen before, rather than on predictions drawn from the properties of the drug, biologic or device under study. To support that decision, a protocol names the origin of its reference safety information, for instance the Investigator's Brochure (IB) or approved labeling. Both instructions are given under the Expectedness heading, 8.3.3.3, of the clinical trial protocol template shipped in the clinical-trial-protocol skill of anthropics/healthcare, Anthropic's GitHub repository.